**Before my team installs a desktop extension in Claude Desktop, do I need to put Node.js on everyone's machine and spin up a server somewhere?**

You need neither. A desktop extension is an installable package that runs a Model Context Protocol (MCP) server locally, and it installs with one click through Claude Desktop. There are no dependencies to manage, because a built-in Node.js runtime is included.

The server side is equally light: there is no cloud infrastructure to provision, since the MCP server runs on each user's own machine. Keep in mind that in an organization, owners can control which extensions users have access to through the desktop extension allowlist.